**Q: Suppose Claude makes twenty tool calls in a row without a word. How many reminders would Anthropic's sample loop have sent?**

**A:** Three, after silent steps 5, 10 and 15. The Python example for this beta Claude API pattern sets `QUIET_LIMIT = 5` and `MAX_REMINDERS = 3`:

```python
if spoke:
    quiet_steps = reminders = 0
else:
    quiet_steps += 1
if quiet_steps >= QUIET_LIMIT and reminders < MAX_REMINDERS:
    messages.append(
        {"role": "system", "content": REMINDER, "clear_at": "next_user_message"}
    )
    quiet_steps = 0
    reminders += 1
```

`spoke` is true when the step showed the user some text. Each reminder, a turn-scoped system message that lasts until the next user message, sets `quiet_steps` back to zero, so five more silent steps must pass before another. At step 20 the cap blocks a fourth. Once Claude speaks, both counters return to zero.